**Q: What is `repo-scout`? I'm assuming it's read-only and can't run shell commands. True?**

True. `repo-scout` is the helper agent in the Champion Kit plugin for Claude Code. Five of the plugin's commands hand their reading to it: `maturity`, `patterns`, `hackathon`, `climb` and `faq`.

Reading files is all it can do, since it has no shell and no file-editing tools. What it reads is limited to the repo and the files you approved, such as a git history export or transcripts you chose to share. What it reports is limited too: only counts, citations, and words from fixed lists.